**I assumed each device keeps its own independent session. If someone signs in with Claude twice to my app, do both token sets survive?**

Don't count on it. With signing in with Claude (a Beta Service), a new sign-in can end the person's earlier tokens, including those held on another device. This applies when both sign-ins have `offline_access` and only sign-in scopes (`openid`, `email`, `profile`, `offline_access`). The two tokens stop at different moments: the earlier refresh token quits working at the code exchange of the new sign-in, while the earlier access token stops within a few minutes. A person who signs in on a tablet can therefore leave a laptop holding a refresh token that no longer works.